The per-model round limit on prompt work is about 3-4 rounds in an eval-driven search to lower a Claude app's cost at equal or better quality. A round means editing the prompt and measuring the result on the eval. The limit is low because the wins arrive in rounds 1-2. Counting is done for each model separately rather than across the whole search. Prompt work can also end sooner, when two consecutive variants fail to beat the current best beyond the eval's noise band.